The Claude API's 400 error stating that `thinking` or `redacted_thinking` blocks in the latest assistant message cannot be modified has a two-step fix. First, send the entire assistant message back unchanged, with its thinking blocks exactly as they arrived. Second, append the `tool_result`, the block that carries the tool's output to Claude. The error is an `invalid_request_error` that occurs when continuing a conversation after a tool call.